**Importer, distributor, authorized representative: aren't those basically one role in ai-inventory?**

They are three separate roles, each with its own test in the ai-inventory skill from Anthropic's claude-for-legal repository (ai-governance-legal plugin). An importer brings an AI system into the EU from a provider established outside the EU. A distributor makes an AI system available on the EU market without being either the provider or the importer. An authorized representative is established in the EU and acts on behalf of a non-EU provider. These are the skill's working tests for EU AI Act roles, and the recorded basis for a role is tagged `[verify against current AI Act text]` for the lawyer to check.